Before Claude Code can open GitHub pull requests through `/ship`, you have to be signed in to GitHub, and you do this once. The tool for it is the GitHub CLI, at version 2.63 or newer. With the CLI installed, go to your shell and run `gh auth login`. Users of GitHub Enterprise append `--hostname <host>` to that same command.